Transcripts left over from measuring run-to-run noise are worth keeping. A developer who reruns a Claude app's unchanged config to learn how large a believable delta is can pull two more figures from the same runs: what share of tokens is output, and how many turns a task takes. Those figures feed the round-0 diagnostic of the model×effort walk, the second step of the cost search order.